**Q: So the Zoom plugin's chaining example keeps using its cached token right up to the moment it expires, yes?**

Not quite: it stops 60 seconds early. In the Node.js example from the REST + webhooks chaining guide of the partner-built Zoom plugin (Anthropic's knowledge-work-plugins repository), `getAccessToken()` keeps the Zoom access token in an in-memory object, `tokenCache`, and checks it first:

```js
const now = Date.now();
if (tokenCache.accessToken && now < tokenCache.expiresAt - 60_000) {
  return tokenCache.accessToken;
}
```

Once the current time is within 60,000 ms of expiry, the function fetches a new token. It then records the expiry as now plus the response's `expires_in` value multiplied by 1000, in milliseconds:

```js
tokenCache.accessToken = data.access_token;
tokenCache.expiresAt = now + data.expires_in * 1000;
```